**Giving each request a live Zoom access token**

An app acting for Zoom users through User OAuth or Device Flow needs an unexpired access token on every request it handles. One way is to check the stored expiry in a step that runs before the request continues: read the user's `access_token`, `refresh_token` and `token_expiry` from the database, refresh if under 300000 ms (5 minutes) are left, and hand the result on as `req.zoomToken` before calling `next()`. The partner-built Zoom plugin in anthropics/knowledge-work-plugins calls this strategy the auto-refresh middleware in its OAuth skill's token-lifecycle guide.

```javascript
let { access_token, refresh_token, token_expiry } = await getUserTokens(userId);
const now = Date.now();
const expiresIn = token_expiry - now;

if (expiresIn < 300000) { // Less than 5 minutes remaining
  // Refresh the token
}

// Attach token to request
req.zoomToken = access_token;
next();
```